Compose hands certain values from your terminal to the self-hosted Claude Managed Agents server, which then makes its model calls with them. An API key exported earlier in that shell is one example. During a database restore on Docker Compose, keep to a single terminal for all `docker compose` commands, and remove the three variables concerned before you start:

```bash
unset ANTHROPIC_BASE_URL ANTHROPIC_API_KEY ANTHROPIC_AUTH_TOKEN
```